**Keeping an idle session on a self-hosted runner**

A Claude Code session on a self-hosted runner can go idle while processes it started are still running on the host. On October 26, 2026, Claude Code 2.1.311 added a way to keep such a session for as long as the host reports those leftover processes. It came as a pair of `self-hosted-runner` options, named `--hold-idle-file` and `--max-hold-min`.